**Taking a customer to the quoted sentence**

A store wants customers to click a link next to Claude's answer and land on the matching sentence of its returns policy. The Claude API won't supply a URL for this, since document citations don't have one, so the destination is something the store's app has to decide. What the citation does provide is position. For a plain-text policy, values such as `"start_char_index": 47` and `"end_char_index": 95` let the app find the sentence, and a PDF citation offers `start_page_number` and `end_page_number` instead.